**How `allowedWorkspaceFolders` affects each kind of migrated work**

`allowedWorkspaceFolders` changes what arrives when Claude Desktop migrates from a cloud provider to Claude Enterprise and a folder is outside its list:

- Sessions arrive without that folder.
- Projects get a new, empty folder instead, in the `Projects` folder of the Claude files folder (by default `~/Claude`).
- Scheduled tasks and Code sessions keep their folders but can't work in one outside the list.

Projects already directly inside that `Projects` folder keep their folder, and a project that had no folder gets one there.